*Stage one of our code-review harness finds bugs with Claude Sonnet 5; stage two verifies them. The stage-one prompt never mentions stage two. Does that matter?*

It does, and the fix is a short addition. Whenever a harness has a separate verification, deduplication, or ranking stage, tell Claude Sonnet 5 explicitly that its job at the finding stage is coverage rather than filtering. Coverage means surfacing every finding, including uncertain and low-severity ones, and leaving the pruning to the later stage. Anthropic's recommended review prompt expresses it like this:

```text
Your goal here is coverage: it is better to surface a finding that later gets filtered out than to silently drop a real bug.
```

Asking for a confidence level and estimated severity per finding also lets a downstream filter rank them.